A logistics firm runs its route-planning assistant on several clouds, and a developer has hard-coded one model name for all of them. While adding Amazon Bedrock, he asks whether the same string carries over.

For Claude Sonnet 5.6 it carries over everywhere except there. The ID `claude-sonnet-5-6` works on the Claude API, Microsoft Foundry, Claude Platform on AWS, and Claude Models on Google Cloud in both its Google managed and Anthropic managed forms. Amazon Bedrock (bedrock-runtime) uses a different ID:

```text
global.anthropic.claude-sonnet-5-6
```

The two AWS-related options are easy to confuse. Claude Platform on AWS takes the plain `claude-sonnet-5-6`, while Amazon Bedrock (bedrock-runtime) needs the form that starts with `global.anthropic.`. His configuration therefore needs a default value plus one override for Bedrock.